**Q: I was picturing three lesson plans, one per level, each with my notes and the kids' tasks together. Is that what the ELA differentiation skill is meant to produce?**

That layout is the one it rules out. Rule R1 (output structure) in the English language arts (ELA) reference of Anthropic's `k12-lesson-differentiation` skill names the hybrid pattern, three per-level documents that each mix teacher notes and student tasks, as a specific failure mode. R1 calls instead for one cohesive teacher-facing differentiation plan that covers all levels in a single document, plus three pure student-ready materials. The student materials are for students only and carry no teacher notes, look-fors or rationale.